Two developers of a wedding-planning assistant on Claude Platform disagree. One believes that turning on the enterprise safety features forces every kind of record into a bucket they run. The other believes they can skip running a bucket altogether.

Both are partly wrong. On Claude Platform, Enterprise Frontier Safeguards (EFS, in beta) requires customer-owned storage, a bucket in your own cloud account, for Sealed Safety Data. That category is the prompts, responses, and model reasoning encrypted in Anthropic's format, so they do need a bucket. For Transcripts (readable copies of a prompt and response) and for Safety Cases (which their team reviews), customer-owned storage is optional on Claude Platform, and they can decide whether to use it.

The choice is specific to Claude Platform. Claude Platform on AWS and Claude Models on Google Cloud (Anthropic managed) require the bucket for Transcripts and Safety Cases too.